A single set of spoken instructions is enough for an elementary school teacher to establish a coaching routine that repeats. The brief is given once, by voice, and Claude then does the work at four on each school day. This example of scheduled teacher coaching is named after its timing: Claude for Teachers presents it as the workflow "Every Day at Four".